**What body syntax stops working when a Claude Code skill is served over MCP?**

Three features of local skills are unavailable in a skill that an MCP server provides to Claude Code:

- `!` commands, the shell command lines in a skill's body
- `@` file references
- substitution of `${CLAUDE_PROJECT_DIR}` and `${CLAUDE_SESSION_ID}`

The reason is that the server, rather than a local file, supplies the content. Before porting a local `SKILL.md` to a server, search it for those patterns and rewrite the instructions so they don't rely on them. Supporting files remain possible, as Claude reads them from the server as MCP resources.